**etoro connector for Claude: which tools does it expose?**

Three. The etoro listing on the Claude marketplace names these tools:

```
execute-read
get-all-routes
get-route-spec
```

These are the tools Claude has available once you connect your etoro account. The connector as a whole is read-only, so none of the three can place, close, copy or transfer. With the connector added, you can ask Claude about your portfolio, open positions, balances, prices for stocks, ETFs, crypto and commodities, and the positioning of Popular Investors. For any actual trade, Claude directs you to etoro's app or website to review and confirm it.